`aws cloudformation describe-stack-events` is the first command that the infrastructure README of Anthropic's riv2025-long-horizon-coding-agent-demo repository gives for a failed stack update. The repository was built for the AWS re:Invent 2025 demo and is now archived. The command shows the events of the stack, which is defined with the AWS CDK and named `claude-code-dev` in the example. A second command, `aws cloudformation rollback-stack`, rolls the stack back and is run only if needed.

```bash
# View stack events
aws cloudformation describe-stack-events \
  --stack-name claude-code-dev

# Rollback if needed
aws cloudformation rollback-stack \
  --stack-name claude-code-dev
```